Before an admin changes a Claude Console setting, a fitness-app developer is asked to list what will stop working. The app has a live coaching chat, a weekly bulk job that writes training recaps, and a long-running agent. All three use remote Model Context Protocol (MCP) servers.

The setting is **Allow access to the MCP connector**, on the Capabilities page, and it governs the beta MCP connector. With it off:

- The chat's Messages API requests that include `mcp_servers` fail with the error code `organization_mcp_servers_disabled`.
- In the recap job's message batch, every request that includes `mcp_servers` gets an `errored` result.
- Claude Managed Agents sessions can't use MCP servers.

The change can take up to an hour to apply. The setting is on by default and is available only on the Claude API, Claude Platform on AWS, and Claude Models on Google Cloud (Anthropic managed).